**`output_config` for raw schemas in the Python SDK**

`output_config` is the argument that carries a raw schema dictionary for Claude structured outputs in the Anthropic Python SDK. From v1.0 onward it is the required place for one, because the older way of passing a dictionary raises an exception:

```python
output_format={...}  # schema dictionary: raises TypeError in v1.0 and later
```

On the API, the schema belongs under `output_config.format`, which needs no beta header. The restriction concerns dictionaries only. A Pydantic model given as `output_format` to `parse()` or `stream()` continues to work.